Start with an inventory when a long Claude API prompt is suspected of slowing things down. List what is in it, then mark what could go. The third step is to identify which part of the user's wait would actually change if the prompt had less in it. All three are answered for the application's own code and not in general terms. In the `/claude-api latency-optimize` workflow, this line of inquiry falls under the lever called Input tokens.